**Identifying groups, users and plugins when filtering plugin usage**

A user who belonged to an RBAC group for only part of a UTC day still counts as a member for that day when plugin usage is filtered by group, which is time-of-usage attribution. The group can be given as a bare UUID or as a tagged id beginning `rbac_group_`, found in responses or from the spend-limits API. Users are identified by the tagged `user_...` ids that responses emit, and plugin names match case-insensitively. These rules govern `rbac_group_id`, `user_id` and `plugin_name` in `filter[]` on the beta Claude API endpoint `GET /v1/organizations/analytics/plugins`.

```
filter[]=rbac_group_id:rbac_group_...
```